**Q: Is there a way to keep everyone within a range of Claude Code versions?**

Claude for Government offers two Config settings for it, in the Claude Code category. With **Minimum Claude Code version** set, Claude Code below that version does not start and tells the member to update. With **Maximum Claude Code version** set, Claude Code above that version does not start. The maximum applies only to the Claude Code command-line tool, while the minimum applies to Claude Code. By default there is no minimum and no maximum. The category appears once your agency has access while Claude Code is in early access.